**Adding tasks in everyday language**

A user of Anthropic's productivity plugin can add work by describing it in ordinary words. The plugin's README gives this example:

```
You: I need to review the budget proposal for Sarah by Friday,
     draft the Q2 roadmap after syncing with Greg, and follow up
     on the API spec from the Platform team
```

All three items are added to the list with their context. Status tracking, triage of stale items and syncing with external tools are then Claude's job. The list that Claude reads, writes and executes against is a markdown file named `TASKS.md`.